"Identify the next champion" is the Claude Code champion kit's pattern for handing on the champion role, which is the role of sharing Claude Code discoveries and answering colleagues' questions. The likely candidate is the colleague who asks the current champion the most questions, since that person is usually ready to take the role on. The champion forwards them the kit, and the two divide the channel responsibilities between them. The effort is described as negligible.